**Practice incident review: the account dashboard with a blank enforcement column**

In this fictional case, a team built a TypeScript dashboard to show which Claude Platform user profiles, the records for individual end customers, Anthropic had restricted or banned.

**Symptoms.** Responses contained neither `enforcement_status` nor `enforcement_actions`. Listing with `enforcement_status[]=banned` returned a `400`.

**First cause.** The code called `client.beta.userProfiles`, and the request's `anthropic-beta` header held `user-profiles-2026-09-04`, which nobody on the team had set. Some releases of the beta namespace add a user profiles beta on their own. That beta and every earlier user profiles beta leave out both enforcement fields and make the `enforcement_status[]` list filter return a `400`.

**First fix.** The user profiles beta had to leave the header, while any other betas could stay. The team switched to the non-beta namespace:

| Language | Call this | Instead of |
| --- | --- | --- |
| Python | `client.user_profiles` | `client.beta.user_profiles` |
| TypeScript | `client.userProfiles` | `client.beta.userProfiles` |
| C#, Go | `client.UserProfiles` | `client.Beta.UserProfiles` |
| Java | `client.userProfiles()` | `client.beta().userProfiles()` |
| PHP | `$client->userProfiles` | `$client->beta->userProfiles` |
| Rust | `client.user_profiles()` | `client.beta().user_profiles()` |
| CLI | `ant user-profiles` | `ant beta:user-profiles` |

**Second cause.** The fields appeared, yet some rows stayed stale. The dashboard refreshed a row only when `updated_at` had advanced, and changes to `enforcement_status` and `enforcement_actions` don't reliably update that timestamp.

**Second fix.** The dashboard now stores both enforcement fields and, on each periodic listing, compares them with the values it saw last time.